Version v6.7.2.26830 of the Zoom Windows Meeting SDK is the release behind the Windows guidance in the partner-built Zoom plugin for Claude. A developer comparing an installed SDK with that guidance would check against this number. The guidance is contained in the skill named zoom-meeting-sdk-windows, kept at `partner-built/zoom-plugin/skills/meeting-sdk/windows/SKILL.md` in the GitHub repository anthropics/knowledge-work-plugins.